Where is the deny reason recorded when an Azure workload's Microsoft Entra token is turned down for Claude API access? The HTTP reply will not say: a rejected Workload Identity Federation exchange yields only an opaque `401` of type `authentication_error` reading `Authentication failed`. The reason appears in the Claude Console instead. Visit `https://platform.claude.com/keys/workload-identity?tab=history`, which is the authentication history page.